Before a team meeting, a portfolio manager at a small fund wonders what ground an automated industry report would actually cover, since he needs the size of the market and the shape of the competition, not just company profiles. The sector command in the equity-research plugin of Anthropic's anthropics/financial-services repository answers this in its instructions to Claude:

> Load the `sector-overview` skill and create an industry landscape report covering market sizing, competitive dynamics, and investment implications.

The command therefore directs Claude to load the `sector-overview` skill first and then build a report on three topics: how large the market is, how the competition works, and what the picture implies for investors. The repository's README cautions that nothing in it is investment advice and that its agents do not make investment recommendations, so he treats the investment implications as a draft awaiting human sign-off.